**MCP error details objects**

`BetaMCPServerNameInvalidErrorDetails` and `BetaOrganizationMCPServersDisabledErrorDetails` are the two error details objects in the Claude API's Beta reference that relate to MCP (Model Context Protocol) servers. Each has one field, `error_code`, fixed to the string that identifies its error:

```
BetaMCPServerNameInvalidErrorDetails object
  error_code: "mcp_server_name_invalid"

BetaOrganizationMCPServersDisabledErrorDetails object
  error_code: "organization_mcp_servers_disabled"
```